Settings > Design systems in Claude lists your own design systems, those shared with you and those shared with your organization. Manage design systems, at the foot of the + > Design system menu, opens the same page. The Usable by column shows who can use each one, the default has a Default badge, and the row menu lets you open, share, rename or delete your own. Owners of Team and Enterprise organizations get a further view under Organization settings > Artifacts, showing every design system shared with the organization, where they can set or remove the default. Design systems are in beta on Pro, Max, Ultra, Team and Enterprise plans.